A legal researcher on a Team plan has spent months collecting chats, files and instructions in folder-like groups in Claude. After hearing that a redesign had arrived, he worried that his setup would vanish or behave differently.

It stays as it was. Before the redesigned Claude projects came to Team and Enterprise plans, announced on November 30, 2026, projects were folders that grouped chats with files and instructions, and the member started each chat. Those existing projects now carry the name classic projects. They keep working the way they did, and members can still create them, so the researcher can make another folder-style project if he prefers that. Classic projects and the new kind, in which Claude creates threads from a main chat, appear together in one list.